The configuration of Anthropic's product-legal plugin can be changed in three ways. The user can edit `~/.claude/plugins/config/claude-for-legal/product-legal/CLAUDE.md` directly, run a full re-interview, or re-check what is connected:

```
/product-legal:cold-start-interview --redo
```

```
/product-legal:cold-start-interview --check-integrations
```

According to the cold-start-interview skill, the settings tuned most often are the risk calibration tables, the review framework categories and the escalation matrix. It says a review that feels too cautious, too loose or wrongly framed is usually fixed there.